**DataCamp plugin for Claude**

DataCamp is a plugin listed in the Claude marketplace, at claude.com/marketplace/plugins/datacamp. Its listing describes it in one line: "DataCamp catalog and team admin for your AI assistant." The description names the plugin's two halves. One is access to DataCamp's catalog of courses, tutorials, projects, and exercises. The other is team administration, covering groups, members, and assignments. The listing carries an "Add to Claude" link.